**Migration checklist: from Google Cloud to Microsoft Foundry, with refusal handling in mind**

Suppose a service calls the Messages API through Claude Models on Google Cloud and will move to Microsoft Foundry. The service handles classifier refusals, the HTTP 200 responses with `stop_reason` set to `refusal` that come back when a safety classifier declines a request.

**Write down the starting point.** Google Cloud has two variants, Anthropic managed and Google managed, and they share one list of twelve models for Messages API classifier refusals: Claude Fable 5.2, Claude Mythos 5.2, Claude Fable 5.1, Claude Mythos 5.1, Claude Fable 5, Claude Mythos 5, Claude Opus 5.6, Claude Opus 5.5, Claude Opus 5, Claude Sonnet 5.6, Claude Sonnet 5.5 and Claude Haiku 5.5.

**Find out where the Foundry deployment is hosted.** Microsoft Foundry (hosted on Anthropic) lists those same twelve models. Microsoft Foundry (hosted on Azure) lists five: Claude Opus 5.5, Claude Opus 5, Claude Sonnet 5.6, Claude Sonnet 5.5 and Claude Haiku 5.5.

**Compare your models with the target.** With Azure hosting as the destination, seven models from the Google Cloud list have no entry for classifier refusals: the three Claude Fable versions, the three Claude Mythos versions and Claude Opus 5.6. With Anthropic hosting, all twelve keep their entry.

**Note what would survive a later move.** Claude Opus 5.5, Claude Opus 5, Claude Sonnet 5.5 and Claude Haiku 5.5 are listed on both Foundry hostings, both Google Cloud variants, Amazon Bedrock, Amazon Bedrock (bedrock-runtime) and Claude Platform on AWS. Claude Sonnet 5.6 isn't in that group, because Amazon Bedrock doesn't list it.